# How to get a baseline score with the single agent loop kit

The single agent loop kit (anthropics/single-agent-loop-kit) removes a subagent only when eval numbers show that its replacement holds, so step 1 is a baseline: a score for the system as it is today.

1. **Supply the two prerequisites.** You need a way to run the system on a test request outside production, and a person who can say what a correct outcome is for the common requests. The README says to fix either gap before going on, because "without a score, a migration is a matter of opinion." An existing eval is not required, since the baseline step builds one with you.

2. **Build or extend the eval.** The step hands this work to an existing Claude Code command:

   ```
   /claude-api build-eval
   ```

3. **Keep the first run small.** An eval run calls your model for every task, every rep (a repeat of a task) and every version. The README recommends beginning with ten tasks and two or three reps. The audit is priced differently: it reads code and costs what a Claude Code session costs.

4. **Read the estimate before approving.** The single-agent-loop skill asks before every paid run and gives a token estimate based on runs it has already measured.

5. **Tune later if needed.** When a fold, the conversion of a subagent into a skill and tools, comes up short, the kit uses this command on the skill or tool description:

   ```
   /claude-api hillclimb
   ```

In the kit's support-desk example, that command and its report work directly on the eval runner's output, because the runner writes the results layout that `/claude-api build-eval` uses.